**Matching identifiers across plant systems while keeping the originals**

To compare keys from different systems without losing what each system recorded, the Claude for Manufacturing plugin keeps the original key verbatim and matches on a normalized copy. That copy is produced by five rungs taken strictly in sequence, starting with trimming and continuing through case, punctuation and leading zeros to the revision suffix. Any rule that fires leaves a log entry that can be reported. This is Step 4 of the `data-consolidate` skill (anthropics/claude-plugins-official), which points to `reference/join-keys.md` for the ladder, the six keys and each key's source of truth.